**Who writes to the conversation when you run async tools yourself?**

Your own code does. The SDK's tool runner doesn't support Claude async tools, so a program that runs a slow tool in the background calls the Messages API directly and maintains the conversation itself. There are two kinds of writes: what Claude sent back, and what the tools produced. Both have to respect the async tools rules for late results, the outcomes that background calls deliver after their first answer. Anthropic's Python tutorial gives each kind its own function, `add_response` for Claude's content and `add_results` for tool results:

```python
add_response(response.content)
add_results(late_results)
```